**Our `anthropic_access` activity has a `transparency_log_leaf_index`. That proves it's in the tamper-evident log, right?**

It doesn't. In the `anthropic_access` activity returned by the Compliance API's `GET /v1/compliance/activities`, `transparency_log_leaf_index` is the transparency log's org-scoped leaf index, supplied when the activity was ingested through the tamper-evident log. It is an unverified lookup hint, and its presence is never evidence that the log includes the activity. Before you treat the record as tamper-logged, verify the log's inclusion proof. The field is an optional number and is absent for activities recorded before transparency-log coverage or outside that coverage.